**`ImageDimensionsTooLargeErrorDetails` (Claude Messages API)**

`ImageDimensionsTooLargeErrorDetails` is an error details object in the Claude Messages API with the `error_code` value `"image_dimensions_too_large"`. Its number field `max_side_length_pixels` reports the limit that the images exceeded. That limit is the largest width or height, in pixels, that an image on that request may have. The object also includes a `paths` array of strings.

```
error_code: "image_dimensions_too_large"
max_side_length_pixels: number
paths: array of string
```